A planetarium's exhibit-guide team builds its alert subscriptions from a settings file. In a new environment that file is blank, so the setup step sends an empty list of notification kinds and gets a `400`.

The step creates an organization webhook endpoint (beta, Claude API Admin API), whose `enabled_events` field names the event types it receives. A create request with no event types is rejected with a `400` whose message says what's wrong. The field's other `400` occurs when the list holds a type that organization webhook endpoints don't accept, and that message lists the accepted types. A valid create in the Python SDK:

```python
client = anthropic.Anthropic()

endpoint = client.beta.organization.webhooks.create(
    url="https://example.com/anthropic-webhooks",
    name="Key alerts",
    enabled_events=["external_key.failed", "external_key.recovered"],
)
```

Updates treat an empty list differently: the endpoint keeps the event types it already had.